**A Bedrock guardrail that never seems to apply**

Ingrid administers Claude Code for a retailer. Traffic passes through a Claude apps gateway to Amazon Bedrock, and she named the company's Bedrock guardrail in a header in managed settings, the settings an organization pushes to its users. In testing, the guardrail appears to have no effect.

The Claude apps gateway does not forward an Amazon Bedrock guardrail that managed settings name in a header. The gateway has its own place for one: a `guardrail` on the `bedrock` upstream, an upstream being the provider that the gateway sends requests to.

Claude Code 2.1.319 (November 6, 2026) added a gateway start-up log warning for exactly this mismatch. It appears when managed settings name a guardrail in a header and no `bedrock` upstream sets a `guardrail`. Ingrid checks the start-up log for it and sets `guardrail` on her `bedrock` upstream.